**What loop-based batching saves**

Loop-based batching is a programmatic tool calling pattern on the Claude API in which code in the code execution container calls one of your tools once per item. It needs tool version `code_execution_20260120` or later, and it has three effects:

* **Round trips:** N model round trips, one for each item such as a sales region, become 1.
* **Large results:** the code works through big result sets before anything returns to Claude.
* **Tokens:** only aggregated conclusions come back, so raw data doesn't consume tokens.